Three pairs show where a Claude Enterprise organization's AI security server gets a say. A hosted Claude Security scan (beta) isn't sent to it, but a user's session for fixing a finding is checked, as is the Claude Security plugin in Claude Code. A Code Review run on a GitHub pull request (research preview) isn't sent, while a local `/code-review` in Claude Code is checked. The model calls that assemble a smart report aren't sent, yet the user's typed or uploaded input for creating it is. Only the checked items are governed by Inference hooks.